**Starting a new Slack thread without repeating the context**

Handing a discussion to a new thread would normally mean retelling what was already said. With Claude in Slack, known as Claude Tag, that retelling can be skipped, because one command gives the new conversation the earlier thread as its background. A short prompt that refers to the earlier discussion is therefore enough. The command is `!fork`, and it is sent from within a public-channel thread where Claude is already a participant.

```text
@Claude !fork summarize what we decided and continue from there
```